# Design Note: Conventions for Our Claude Code Subagents

This note sets team rules for custom subagents, the specialized assistants that Claude delegates to in Claude Code.

**One task each.** Every subagent is built to do one specific thing well. A reviewer reviews; it doesn't also analyze data.

**Distinct, compact descriptions.** Routing depends on the `description` field, which Claude uses to decide when to delegate. Each one must be specific enough to point at a single subagent. Together they must fit the 15,000-token description budget; Claude Code shows a warning once the descriptions of non-built-in subagents exceed it. Detail goes in the system prompt, which loads only when that subagent runs.

**Minimal tools.** We grant only the permissions a task needs, for security and for focus. Our reviewer follows Anthropic's example:

```yaml
name: code-reviewer
tools: Read, Grep, Glob, Bash
model: inherit
```

It uses git diff to look at recent changes and reports at three priorities: critical issues (must fix), warnings (should fix), and suggestions (consider improving). Nobody should describe it as unable to modify files. Edit and Write are missing, but Bash remains a route to changing them.

**Version control.** Project subagents are committed so the whole team shares them.

**Forks.** A fork is a subagent that inherits the whole conversation along with its system prompt and tools, so our definition files don't shape it. Anyone who wants Claude to stop starting forks, while fork mode stays on, adds a deny rule to their settings:

```json
{
  "permissions": {
    "deny": ["Agent(fork)"]
  }
}
```